# How to connect GitHub so Claude Code can start a cloud session

Starting a cloud session from a local repository, for example with `/autofix-pr`, can stop at this message in Claude Code:

```text
GitHub isn't connected to your Claude account, so this repository can't be cloned in the cloud. Run /web-setup to connect with your GitHub CLI login, or connect on the web at https://claude.ai/connect-github
```

Claude Code refuses the launch because your Claude account has no GitHub account connected, or because an earlier connection expired.

## Steps

1. Connect GitHub in one of two ways. Running `/web-setup` connects your GitHub CLI login to your Claude account. Alternatively, open https://claude.ai/connect-github and connect an account on the web.
2. Wait a minute after connecting.
3. Run the original command, such as `/autofix-pr`, again.

## The same text in `/schedule`

Creating a cloud scheduled task with `/schedule` can display this message too. There it takes the form of a setup note that names the repository, and it doesn't prevent you from creating the task.

## If you run an older version

Before v2.1.268, Claude Code described this condition differently. It reported a temporary failure of the Claude GitHub App check and suggested that you retry or install the app. Neither action connects a GitHub account to your Claude account, so the steps above are the ones that resolve a missing or expired connection.